Inside a headless container, a localization agent for a mobile game edits translation files and runs a script that checks for missing strings. There is no screen, mouse or keyboard, yet the shell and file-editing tools it started with were tied to the system prompt for computer use.

The tool versions that Anthropic released on February 24, 2025 decoupled the text editor and bash tools from the computer use system prompt:

- `bash_20250124` had the same functionality as the previous version, was independent of computer use, and required no beta header.
- `text_editor_20250124` also kept its earlier functionality, stood apart from computer use, and required no beta header.
- `computer_20250124`, the updated computer use tool, required the `computer-use-2025-01-24` beta header.

The localization agent needed only the first two, so its requests could omit that beta header.